**Writing an MCP Events server. Should I generate a fresh random `eventId` per delivery? And what goes in the cursor?**

A fresh ID per delivery would defeat the field's purpose. In the MCP Events extension (`io.modelcontextprotocol/events`, Beta), `eventId` has to stay stable for an upstream event, because clients discard duplicates within a subscription by comparing it. Use the stable event ID that the upstream system already assigns.

The cursor is a position in the event stream, defined by your server and opaque to clients. Encode the upstream position in it, so that a client resubscribing after a disconnect or restart can resume from there. If an event type has no addressable history, return `cursor: null` for it.